Array fields on a Claude Managed Agents (beta) agent, namely `tools`, `mcp_servers` and `skills`, are replaced in full by an update and never merged with what is stored. An empty array or null clears the field. Custom tools need extra care: when updating an agent or a session, include each custom tool's `permission_policy`, because a missing one goes back to `always_allow`. If the tools being sent were read earlier, check that the field is still present. Emptying `tools` in Python:

```python
client.beta.agents.update(agent.id, version=agent.version, tools=None)
```